**Reading Google Cloud Secret Manager from an Agent Proxy pod**

A pod running Claude Code's self-hosted Agent Proxy on Google Cloud should fetch Secret Manager values under the identity of its own Kubernetes service account. One check comes with this arrangement: across every cluster in the same workload identity pool, no other workload may be able to run with the proxy's namespace and service account. The mechanism that gives the Kubernetes service account this Google Cloud identity is Workload Identity.